**Which setting turns off automatic plugin updates in local Code sessions on Claude Desktop 3P, and what else does it change?**

Any one of three Claude Desktop on third-party (3P) keys stops them, and each carries a side effect:

* `disableAutoUpdates` set to `true`: Claude Desktop itself stops updating too.
* `disableNonessentialTelemetry` set to `true`: product analytics end, along with Claude Code's other nonessential requests to Anthropic.
* `userPluginMarketplacesEnabled` set to `false`: every marketplace that your organization didn't provision is hidden, and plugins from those marketplaces no longer load.

Pick the key whose extra effect you can accept. If you deploy the Restricted profile or the Locked down profile, at least one of these keys is already set.